A press release drafted by Claude might state a product detail that conflicts with the brief it was given, or assert something that is simply untrue. Either slip can weaken the reliability of the AI-driven solution that produced the draft, and advanced language models such as Claude are not immune to making one now and then. Output of this sort, wrong on the facts or at odds with its context, is called a hallucination.